The `/plugin` interface in Claude Code received navigation improvements in version 2.1.326. Its Discover and marketplace lists fit short windows with the cursor and key hints on screen, and they respond to Home, End, PgUp, PgDn, the mouse wheel and clicks. On the Installed tab, Home, End, PgUp, PgDn and clicks now work, and hidden rows are counted. In the Errors tab, uninstalling from an error asks first.